**Reference: how far each App Attest setting reaches**

Several controls surround an iOS or macOS app that calls the Claude API with App Attest (through the Claude for Foundation Models Swift package, in beta, OS 27 betas required). They act at different levels, and mix-ups between those levels cause surprises. An app integration, mentioned below, is the app's registration in the Claude Console.

| Control | Reach | Duration |
|---|---|---|
| Access token | Scoped to the workspace; sends messages and counts tokens only | Expires after 1 hour |
| Workspace choice | One workspace per app integration, billed for the app's usage | Cannot be changed after creation |
| Anthropic Human Review | If turned off in a workspace, App Attest doesn't work there | Check before picking the workspace |
| Revocation | Every bundle ID in the integration | Permanent |

**Tokens do not reach the person.** A token identifies the app and carries no end-user identity. A rule such as a daily message allowance per user has to be handled in the app.

**Retention reaches past the app.** Covered Models, such as Claude Opus 5.6 and Claude Fable 5.2, require 30-day data retention. An organization with legacy zero data retention (Legacy ZDR) allows its app to call them by enabling 30-day retention for the app's workspace, and that same setting then applies to Developer API key requests in the workspace.

**Revocation reaches tokens already issued.** To stop a compromised or retired app, open the three-dot **More actions** menu on the integration's row of the App integrations page, choose **Revoke**, and confirm. Outstanding tokens are revoked, and devices are refused new ones.